**Several MCP OAuth refresh types show up for Managed Agents vault credentials. Which one is for what?**

The beta Claude API for vaults has three, and each deals with OAuth refresh tokens at a different point. `BetaManagedAgentsMCPOAuthRefreshParams` holds the refresh token parameters that you use when creating a credential with refresh support. `BetaManagedAgentsMCPOAuthRefreshResponse` is the refresh token configuration that comes back in credential responses. `BetaManagedAgentsMCPOAuthRefreshUpdateParams` holds the parameters for updating the refresh token configuration.

The suffix after the shared `BetaManagedAgentsMCPOAuthRefresh` prefix tells them apart. A name ending in plain `Params` belongs to creation, `UpdateParams` belongs to updates, and `Response` marks the configuration that the API returns to you.